**When a gateway's login redirect keeps Claude Desktop from signing in**

A gateway or MCP server that sends unauthenticated requests on to a sign-in page never gets Claude Desktop to start its OAuth flow. The redirect simply doesn't count as a request for sign-in. For a managed MCP server (one that an administrator adds for the organization's Claude Desktop users), the operator has to change how unauthenticated requests are answered. The required answer is the status code HTTP `401`.